**Promises for joining and starting meetings on iOS in Zoom's React Native wrapper**

When an iOS app joins or starts a meeting through the Zoom Meeting SDK React Native wrapper, the outcome arrives as a promise that is either resolved or rejected. The work itself is passed to native meeting service methods by the wrapper's native iOS layer, known as the iOS bridge. Native bridge notes in the partner-built Zoom plugin for Claude (GitHub repository anthropics/knowledge-work-plugins) attribute this behavior to two calls, `joinMeeting` and `startMeeting`.